https://support.claude.com/ is the address of support, the place to turn for help with production issues involving the Claude API. Its role differs from that of the release notes, which are for following updates to beta features (experimental capabilities enabled through the `anthropic-beta` header). A developer whose deployed application has a problem contacts support; one who wants to know how a beta has been updated reads the release notes.